# Field Reference Card: Async Tools in the Claude API

Async tools let an application answer a slow tool call right away and deliver the real outcome in a later message, called a late result. They need a model that supports async tools. Two JSON shapes carry the feature.

## The wait tool entry in `tools`

```json
{ "type": "wait_20261101", "name": "wait", "max_wait_seconds": 600 }
```

- `type`: fixed at `wait_20261101`.
- `name`: fixed at `wait`.
- `max_wait_seconds`: optional. It is the longest that a single wait can last, given as an integer from `1` to `86400` seconds. The API tells Claude the value but doesn't enforce it, so the application applies the limit.
- `cache_control`: optional, and it behaves as it does on other tools.

## `status` on a `tool_result` block

Exactly three values exist:

| Value | State of the call | Equivalent form |
| --- | --- | --- |
| `running` | In progress and open to more results | None |
| `completed` | Ended | A block with neither `status` nor `is_error` |
| `failed` | Ended with an error | `is_error: true` |

## Constraints

1. `status` and `is_error` never appear on the same block, regardless of their values.
2. A `failed` result needs `content` that is text and isn't empty, the same rule that applies to `is_error: true`.
3. The wording of `content` can't keep a call open. A first result that says "still running" but has no `status` is final, and the call takes no late results.
4. `completed` and `failed` are valid on the first result of any tool that the application runs, custom or not. Such a call works without the wait tool in the request.